Reviewing a nonprofit's annual report that was drafted with Claude, board member Ifeoma finds one paragraph that rambles. She starts composing a chat message describing its location: "third paragraph under Programs, the one that begins with…"

Comments in Claude Docs are a more direct route. In a doc, she selects the text and leaves a comment on it. An ordinary comment is a note for her collaborators. Mentioning @Claude in the comment asks Claude for an edit, for example: "@Claude shorten this to two sentences."

Claude replies in the comment thread, makes the change, and explains what it did and why. It acts with the permissions of the person who asked, so the edit requires that Ifeoma be permitted to edit the doc herself. She may also see comments Claude left while drafting, which explain its choices or ask a question.